**Design note: modeling the outcomes of Create Workspace Member in the Claude API**

Our internal tool adds Users to Workspaces through the Claude API's Create Workspace Member endpoint. This note sets out how the tool represents what comes back.

*Success.* A call that works returns HTTP 200 and a `WorkspaceMember` object, the record of a User's membership in a Workspace. For example:

```json
{
  "type": "workspace_member",
  "user_id": "user_01WxYzAbCdEfGhJkMnPqRsTu",
  "workspace_id": "wrkspc_01AbCdEfGhJkLmNpQrStUvWx",
  "workspace_role": "workspace_admin"
}
```

Our data model mirrors the four fields: `type`, `user_id`, `workspace_id` and `workspace_role`. We treat `type` as a constant, since for Workspace Members its value is always `"workspace_member"`. The two IDs are stored as strings.

For `workspace_role`, the model follows the `WorkspaceRole` type and allows five values: `"workspace_admin"`, `"workspace_billing"`, `"workspace_developer"`, `"workspace_restricted_developer"` and `"workspace_user"`. We keep `"workspace_billing"` in that list because the object type includes it, even though Create Workspace Member cannot assign that role.

*Failure.* Two error codes specific to this endpoint get their own cases. The code `workspace_member_limit_exceeded` comes with HTTP status 400 and means that the Workspace has hit the member limit Anthropic set for it, so the tool tells the operator that the Workspace is at its limit. The code `sandbox_egress_restricted` comes with HTTP status 403, and the tool shows it to the operator by name together with the status. Any other failure goes to a general case that displays the status and the response body.